**I can't remember whether I registered our issuer URL with the MCP server's authorization server. Surely the API would have complained when I added the credential?**

It wouldn't have. Creating a `wag` credential (a workload authorization grant credential in a Claude Managed Agents vault, in beta) never contacts the MCP server, so a successful response tells you nothing about whether the server will accept your agent. The issuer URL comes back in that creation response, and registering it is a later step.

The validation endpoint for OAuth credentials can't settle the question either, since it doesn't support `wag` credentials. To find out, start a Managed Agents session that references the vault and have the agent use one of the server's tools.